Attaching a memory store to a session calls for the store's unique ID, a string of the form `memstore_...`. In the Anthropic Terraform provider (public beta), that string can be looked up by listing stores with the `anthropic_beta_bedrock_memory_stores` data source, where each entry of the `items` list carries it in the read-only attribute `id`.

```hcl
data "anthropic_beta_bedrock_memory_stores" "listing" {}

output "matching_ids" {
  value = [
    for s in data.anthropic_beta_bedrock_memory_stores.listing.items : s.id
    if s.name == var.store_name
  ]
}
```